**Q: I'm the Organization Owner on our Claude Team plan. If I set up 10x Genomics, it's installed for everybody, correct?**

Not quite. On Claude Team and Enterprise plans, your part as Organization Owner is making the 10x Genomics desktop extension available to the organization. Each person still installs it from inside the Claude Desktop App, through Settings > Extensions, and authenticates with a 10x Cloud Analysis account. How you make it available depends on the Desktop Extension Allowlist, which restricts the extensions users can access. With the Allowlist on, you add 10x Genomics to your team. With it off, everyone can already reach the Desktop Extension directory.